Packaging a self-hosted forum plugin that summarizes long threads with Claude, a PHP developer is drafting the install checklist. Forum owners may connect through Claude Platform on AWS or through the Anthropic-managed offering on Google Cloud, and the checklist so far names only the SDK itself.

Each of those routes needs another line. The Anthropic PHP SDK has two platform clients in beta, and each requires an additional package as a soft dependency:

- `Anthropic\Aws\Client`, for Claude Platform on AWS, requires `aws/aws-sdk-php`.
- `Anthropic\GoogleCloud\Client`, for Claude Models on Google Cloud (Anthropic managed), requires `google/auth`.

The developer lists the matching package under each option, next to `anthropic-ai/sdk`, and labels both options as beta so that forum owners know their status before picking one.